A skill in Claude Code is a folder with a `SKILL.md` file inside it. That file carries three things: a name for the skill, a description, and the procedure itself. The description is what triggers the skill, and the procedure holds the steps Claude follows once the skill is in use. Skills are a way to automate work that comes up repeatedly as a project grows.